**Tempted to launch every command at once?**

Seeing four shell requests arrive in one Claude API response, a developer might want to start them simultaneously in separate shells and reply as each finishes. The expected handling is different. The commands go through one session, sequentially, following the order of the `tool_use` blocks, and their four `tool_result` blocks are gathered into a single `user` message. This applies whenever Claude makes several calls in one response to the bash tool, whose current version is `bash_20250124`.